**Q: Beginner question. People keep saying "platform" and "end customer" when they talk about EFS on Google Cloud. Who is who, and is this generally available?**

For Enterprise Frontier Safeguards (EFS) on Claude models on Google Cloud (Google managed), a platform is a company that runs a Google Cloud project and serves Claude from it to its own customers. Those customers are the end customers.

Once EFS is on, the prompts and responses that get retained are written to a Cloud Storage bucket in a project belonging to the platform.

It isn't generally available yet. EFS is in beta, a stage that Google Cloud labels Preview. One coverage gap to plan around is batch prediction, which EFS doesn't cover.